Adding Zoom Phone users in a batch, or updating multiple users' properties in a batch, requires a suffixed granular OAuth scope; a plain one is not listed. The Users table in the partner-built Zoom plugin of Anthropic's knowledge-work-plugins repository gives four `batch_users` scopes, the first pair for batch adding and the second pair for batch updating:

```
phone:write:batch_users:admin
phone:write:batch_users:master
phone:update:batch_users:admin
phone:update:batch_users:master
```